# Reviewing a Zoom Video SDK macOS app against the Zoom plugin's design guidance

The partner-built Zoom plugin for Claude, found in the GitHub repository anthropics/knowledge-work-plugins, gives three pieces of design guidance for apps that use the Zoom Video SDK on macOS. They appear in `partner-built/zoom-plugin/skills/video-sdk/macos/concepts/architecture.md`. A developer can turn them into a three-step review of an existing app.

**Step 1: Find every place that touches the SDK.** The plugin advises gathering SDK access behind a single coordinator/service boundary. In its architecture that role belongs to the Session Coordinator, the component that stands between the app's views and the SDK. SDK calls scattered outside such a boundary depart from the guidance.

**Step 2: Look at how state is stored.** The guidance reads, "Separate render state from transport/session state." Check whether the app holds these as two distinct things. The plugin's architecture shows view/window render state as its own element, driven by the Session Coordinator, while the SDK's delegate/event stream is delivered to the coordinator.

**Step 3: Trace join, share, and leave.** These three actions are the ones the plugin says to handle as explicit transitions. For each of them, confirm that the app models it as a transition that can be pointed to in the design.

An app that passes the review has centralized SDK access, two separated kinds of state, and explicit transitions for joining, sharing, and leaving.